After a long phone call with a donor, Priya, a fundraiser at a regional museum, has a page of scribbled points and a promise to send a proposal by the end of the month. She wants the conversation on record, a view of earlier contact with this donor, and a dated reminder. Her team tracks donors in Attio, a CRM (customer relationship management system).

According to the Attio listing in the Claude marketplace, the Attio integration lets users do all three from Claude: log notes from calls and meetings, track engagement history, and create follow-up tasks with deadlines.

Once Priya has used the listing's "Add to Claude" button, she can log the call as a note, review the donor's engagement history, and create a follow-up task with her deadline. The listed tools include create-note and create-task.